**Transcribing long recordings or many files on Zoom**

Long recordings and large sets of files call for a job that is submitted and then tracked, either through polling or through webhook notifications. In Zoom AI Services Scribe, such a job is submitted with:

```text
POST /aiservices/scribe/jobs
```

The Scribe Transcription Pipeline use case in the Zoom plugin for Claude (anthropics/knowledge-work-plugins) calls this variant batch mode, in contrast to fast mode for one short file.